`permission_policy` controls how tool calls get approved in Claude Managed Agents, and the recommended setup has three parts. The `default_config` of the prebuilt toolset (`agent_toolset_20260401`) is set as follows:

```
permission_policy: {type: auto}
```

Any individual tool whose calls a person must review first receives `always_ask`. The `mcp_toolset`, which covers tools from MCP servers, is left alone, because `always_ask` is already its default.